Getting repository changes into a Claude Team or Enterprise organization marketplace connected to GitHub can be manual or automatic. For the manual route, push the changes, open Organization settings > Plugins & skills, go to "Marketplaces," and click "Update." For the automatic route, merges of pull requests into the default branch start a sync when "Sync automatically" is on, as do direct pushes there after the webhook is set up. Modified plugins gain a new version while older ones remain in history.